**Worked example: reading evaluation results for a Claude ticket router**

Suppose a team classifies support tickets with the Claude API and adopts two sample thresholds: 95 percent accuracy out of 100 tests, and an average 50 percent reduction in cost per classification across 100 tests compared with its current routing method. Accuracy here is the share of tickets whose predicted intent, or request category, matches the labeled one. The team's results below are invented for illustration.

**Accuracy check.** The router gets 84 of 100 tickets right. The threshold calls for 95, so it misses by 11 tickets.

**Cost check.** Average cost per classification comes to 40 percent of what the current method costs. That is a 60 percent reduction, which clears the 50 percent target.

**Choosing a change.** The team reads the 16 wrong tickets and finds that most use wording unlike anything in the prompt, because its requests vary a great deal. Examples improve performance more effectively than any other technique, yet one prompt can hardly hold enough to cover such variety. The team therefore employs a vector database to run a similarity search over a dataset of examples, retrieving the closest matches for each ticket.

**Evidence for the choice.** Anthropic's classification recipe at https://platform.claude.com/cookbook/capabilities-classification-guide describes this retrieval approach in detail, and the approach has been shown to lift accuracy from 71 percent to 93 percent. The team then reruns its 100 tests and checks the new accuracy and cost figures against the same two thresholds.